Building a request that creates or updates a destination for OpenTelemetry API tracing on Claude Platform requires knowing each field the request accepts, and parsing the reply requires knowing the response fields, `state` and `delivery_health` among them. Both lists are found in the beta organization part of the API docs, in the telemetry destinations API reference: `https://platform.claude.com/docs/en/api/beta/organization/telemetry_destinations.md`.